keep-a-list-live is one of the three skills in the Lusha Talent Sourcing plugin for Claude. According to its description in the Claude marketplace, it reports what changed on a saved candidate list and works the list. The description says to use it when the user asks what has changed, asks to refresh or update a list, or asks whether anyone has moved or been promoted.